Before launching a Java tip-and-bill helper for restaurant staff, the developer looks for the place to switch on strict handling and to mark both amounts as mandatory. The tool was defined only as a class, `CalculateSum`, with two annotated `double` fields named `a` and `b`.

No extra step is needed with the Java SDK's tool runner (beta), the helper that runs Claude's tool calls. Definitions it generates from an input class carry `"strict": true`, the flag for strict tool use. For `CalculateSum`, the SDK also types both `double` fields as `number`, lists both under `required` and sets `"additionalProperties": false`:

```json
{
  "name": "calculate_sum",
  "description": "Add two numbers together",
  "input_schema": {
    "type": "object",
    "properties": {
      "a": { "description": "First number", "type": "number" },
      "b": { "description": "Second number", "type": "number" }
    },
    "required": ["a", "b"],
    "additionalProperties": false
  },
  "strict": true
}
```

The tool function receives the input already parsed into a `CalculateSum` instance.